**Higher cost and latency after falling back from Claude Fable 5.2**

The first turn after a conversation leaves Claude Fable 5.2 can be slower and more expensive, even though no error occurred. A classifier refusal fallback, a client-side retry or a router may have sent it to a different model, such as Claude Fable 5.1. The API removes any thinking blocks unreadable to that model, charges nothing for those input tokens, and the model works without the reasoning. To see what was removed, send the beta header `thinking-binding-controls-2026-08-01` and look in `input_transformations` for entries with `reason: "model_binding_mismatch"`.